An on-call engineer inheriting a Claude Tag gateway worries about being paged overnight. The gateway caches the keys it uses to verify token signatures, and he asks what happens when the issuer begins signing with a new key that the cache has never seen.

In anthropics/claude-tag-wif-gateway-sample, an unknown key id (`kid`) does not cause an immediate rejection. The key cache refreshes once and then decides. If the new key has been published, the refresh finds it, which absorbs key rotation. If the key id is still unknown after that single refresh, the token is rejected with a generic 401.

The repository's README describes this as the Claude Tag documentation's troubleshooting advice, implemented. The logic is in `gateway/jwks.py`, and the offline tests confirm that a token with an unknown key id is rejected.